**Q: I'm new to this and see things like "legacy_workspace" when I look at our keys. What are the different kinds of key?**

That value comes from `key_type`, a field on the Claude API's `APIKey` object. It takes four values, and they are easiest to read alongside `principal`, the field naming who a key acts as.

- `"user"`: the key acts as the user named in `principal`.
- `"service_account"`: the key acts as the service account named in `principal`.
- `"legacy_workspace"`: the key has a Workspace and no `principal`.
- `"legacy_admin"`: the key is an Admin API key, with neither a Workspace nor a `principal`.

So your `"legacy_workspace"` keys belong to a Workspace but don't act as a particular user or service account.